An overnight Python job that asks Claude for an Excel report sometimes ends with no spreadsheet saved and no clue why. Kenji, the engineer on call, needs the script to show what came back.

The Claude Cookbook tutorial "Introduction to Claude Skills" (October 14, 2025) has a pattern for responses from beta Claude Skills such as `xlsx`. It verifies that file IDs are present before any download starts. If the list is empty, it prints the `type` of every block in the response's `content`:

```python
file_ids = extract_file_ids(excel_response)
if file_ids:
    results = download_all_files(
        client, excel_response, output_dir=str(OUTPUT_DIR), prefix="budget_"
    )
else:
    for i, content in enumerate(excel_response.content):
        print(f" {i}. {content.type}")
```

Both helpers come from the cookbook's local `file_utils` module, `excel_response` is the result of `client.beta.messages.create`, and `OUTPUT_DIR` is the target folder. The printed list tells Kenji which kinds of blocks the response held.